A native Windows app with full control over its UI, a bot that joins a meeting with no UI at all, a program that captures or sends audio and video streams, and a tool that records meetings locally or to the cloud are four different projects with one SDK in common. The `zoom-meeting-sdk-windows` skill, in the Zoom plugin of Anthropic's `knowledge-work-plugins` repository, names these as the design purposes of the C++ native Zoom Meeting SDK for Windows.